The session-level `file_id` in Claude Managed Agents (beta) refers to the instance of a file inside one session, as opposed to the original upload. It is created when the uploaded file is mounted in the session's sandbox. The copy that it references is exempt from your Files API storage limits. SDKs vary the spelling of the field: `fileId` in Java, `fileID` in PHP, and `FileID` in C# and Go.